With an hour left before a deck goes out, a deal team needs to know which review comments must be fixed and which can wait. The ib-check-deck skill in the Pitch Agent plugin of Anthropic's anthropics/financial-services repository has Claude structure its report with `references/report-format.md` and sort findings into three severities. Critical findings are number mismatches, factual errors and data that contradicts the narrative, and these block client delivery. Important findings cover language, missing sources and terminology drift, which should be fixed. Minor findings concern font sizes, spacing and date formats, which the skill treats as polish. The team can see from the label which items stop the deck from being sent.